**How `tags.claude_apps[<key>]` counts against grouping limits**

`tags.claude_apps[<key>]`, the group-by value that includes chat and session tags, counts toward the limit of five tags in a request, as project tags do. Neither kind uses up the five dimensions allowed in `group_by`. Pairing it with any other tag, a project tag included, triggers the limits for grouping with another dimension: a range of at most 3 days, with `1h` and `1m` not supported. These rules belong to Claude Platform's beta Usage and Cost Analytics API (`analytics-usage-cost-2026-08-24`), and breaking one returns `400`.